**Q: My MCP tool's signature is `day: date, hour: int, people: int = 1`. What does Claude see for those parameters?**

The MCP Python SDK turns those type hints into the `inputSchema` part of the tool definition, which is what Claude reads to learn about the inputs. The main part looks like this:

```json
"inputSchema": {
  "properties": {
    "day": {"format": "date", "type": "string"},
    "hour": {"type": "integer"},
    "people": {"default": 1, "type": "integer"}
  }
}
```

So `day: date` appears as a string with the format `date`, `hour: int` appears as an integer, and `people: int = 1` appears as an integer with a default of 1. Notice that the entry for `hour` says nothing about which range of hours to use; bare type hints only give the kind of value.